**Q: My understanding is that after installing the Explanatory Output Style plugin I don't have to switch anything on or edit any settings. Is that correct?**

That is correct. Once installed, the Explanatory Output Style plugin from Anthropic's `anthropics/claude-plugins-official` repository activates automatically at the start of every Claude Code session, and no additional configuration is needed. It works through a SessionStart hook, which injects the plugin's instructions as extra context into each session. Because activation is automatic, the instructions are added every time, and the README warns about their token cost and that of the extra output. To stop the behavior later, you can disable the plugin, which keeps its code on your device, or uninstall it, which removes the code.